**Q: I host Claude Code over stream-json with the TypeScript Claude Agent SDK. Sometimes it dies at launch, sometimes it's just slow. Isn't startup timing something only cloud sessions report?**

Not since version 0.3.274 of the TypeScript Claude Agent SDK. That release added `CLAUDE_CODE_EMIT_STARTUP_TIMING=1` for stream-json hosts. With it set, the session's first `system/init` message carries `startup_timing`, the same per-phase breakdown that cloud sessions already emitted. That covers your slow launches.

For the crashes, the same version added `startup_failure_reason`. A stream-json run that hits a known startup failure writes an error result before exiting, and the field appears on that result. It applies to known startup failures, so it is the first thing to check when a run exits at launch.